**`plan`, `apply` and `destroy` halt without effective admin access**

`terraform plan`, `terraform apply` and `terraform destroy` all stop when Terraform already manages Anthropic service accounts, workspace service accounts or federation resources and the federation profile or login has no effective `org:admin` access on the Claude API. The error reads something like "Cannot tell whether the resource exists", and the resources stay in state. To recover, configure the Anthropic provider block that manages them with an `org:admin` credential whose user or service account holds the admin organization role, then rerun the command.